**Q: What is the minimum I have to configure before a Claude Platform on AWS client will work?**

Two values: an AWS region and a workspace ID. Claude Platform on AWS is Anthropic-operated access to the Claude Developer Platform through AWS infrastructure, and its SDK clients have no default for either setting. Supply them as constructor arguments, or set the environment variables `AWS_REGION` and `ANTHROPIC_AWS_WORKSPACE_ID`.

The Ruby SDK shows both styles:

```ruby
# Constructor arguments
client = Anthropic::AWSClient.new(aws_region: "...", workspace_id: "...")

# Or with AWS_REGION and ANTHROPIC_AWS_WORKSPACE_ID already in the environment
client = Anthropic::AWSClient.new
```

Providing only one of the pair is not enough, because nothing fills in the other for you.